Doppel, the anti-phishing and social engineering defense platform, judges the cost of a model by its results. The measure it looks at is cost per task completed, not cost per token. Doppel's reason comes from its October 2026 deep-pivoting test, an exercise in tracing related attacker sites from alerts. In that test Claude Opus, the more capable of the two models, came out cheaper per result than Claude Sonnet, even though each Opus run cost about twice as much.